**Is it true that putting a Claude shopping agent on a retail site makes carts 35% bigger?**

Not as a flat figure. According to Anthropic, retailers running shopping agents on Claude saw carts up to 35% larger, so 35% is the top of the reported range and not a result that every retailer got. Anthropic reported a second number alongside it: shoppers were 60% more likely to complete a purchase. Both figures are Anthropic's claims about results that retailers have already seen, and they appear in its description of the resource "Building commerce agents with Claude" on the Claude Resources page.